Developers looking for Node.js example code that combines Zoom WebSockets with Server-to-Server OAuth, abbreviated S2S OAuth, have a sample to consult. A Server-to-Server OAuth app is also a prerequisite that the Zoom plugin's `setup-zoom-websockets` skill sets for WebSocket subscriptions. The sample that this skill points to is the GitHub repository `just-zoomit/zoom-websockets`.